**I've used Terraform for years and need one configuration to create Claude Managed Agents resources under more than one identity. Does the Anthropic provider show a pattern for that?**

The `multiple-identities` example covers this case. It creates resources under three identities and uses aliased provider blocks to do so. Look for it at `examples/managed-agents/multiple-identities/` in the `anthropics/terraform-provider-anthropic` repository, where it is one of six Claude Managed Agents examples. It is written as a complete configuration that you can copy and run. As with every Managed Agents example apart from `bedrock`, the stated credential is an API key or profile for the target workspace.